The five AI roles in the Claude Academy course "AI Fluency for Creative Work" are No AI, Consultant, Tool Builder, Co-Creator and Medium. The course presents them as a vocabulary for decisions, meaning a set of names for the shapes that a Delegation decision tends to take. It also states that each role has its own Diligence profile, so the profile for Consultant is distinct from the profile for Medium.